**Q: We call Claude through a cloud provider instead of Anthropic directly, so I figured the retention rule for Claude Opus 5.6 isn't something we have to look at. Correct?**

That assumption isn't safe. When Claude Opus 5.6 launched on December 21, 2026, Anthropic named two groups that should check whether they meet the model's data retention requirement: organizations that use zero data retention (ZDR), and organizations that use a cloud platform. You fall into the second group.

The requirement itself is 30-day data retention, unless your organization is eligible to use Claude Opus 5.6 with ZDR. Do that check before you send traffic to `claude-opus-5-6` through your cloud platform.